A maker of subtitling software invoices post-production studios by hand for their share of its Claude bill. The lead engineer wants studios to pay Anthropic themselves and asks what her own team must have in place first.

Linked billing, a feature of Claude Platform OAuth, lets each studio pay for the product's Claude usage through its own Claude organization. Her side needs two pieces. One is an OAuth app, which is the product's registration with Anthropic, created in the Claude Console by an Admin of her company's Claude organization. The other is an identity provider that issues tokens to the product's back end, which can use them to authenticate its requests to `auth.claude.com`.

Each studio needs a Claude organization that pays Anthropic directly. The service is a beta and might not be suitable for production use.